Non-compete enforceability has moved in multiple states in recent years through legislation, agency action and litigation, according to Anthropic's employment-legal plugin, so remembered lists of states that allow non-competes are not to be trusted. The currently operative rules must be researched for each covenant type, whether non-compete, customer non-solicit, employee non-solicit, confidentiality/trade-secret or IP assignment, as each follows its own rules. That instruction to Claude is the third workflow step of the plugin's `hiring-review` skill in the claude-for-legal repository.